**Q: We already have an IAM role set up in AWS. How do I get my Claude agent's runs to use it?**

Set `execution_identity` in the Create Agent request (`POST /v1/agents`, Managed Agents beta of the Claude API). This parameter names the execution principal for runs of the agent. For an AWS IAM role, pass an object with `type` set to `"aws_role"` and `role_arn` set to the role's ARN, which can be at most 2048 characters:

```json
{
  "name": "AWS runner",
  "model": "claude-opus-5-5",
  "execution_identity": {
    "type": "aws_role",
    "role_arn": "arn:aws:iam::123456789012:role/my-agent-runner"
  }
}
```

Substitute your own role's ARN, and send `managed-agents-2026-04-01` in the `anthropic-beta` header. If `execution_identity` is omitted or null, the default principal is stored instead.